Three kinds of bar exam call for three essay formats. A state-specific exam, California or Louisiana for example, uses that state's own essay format; a NextGen Bar Exam jurisdiction uses the integrated performance task / short-answer format, per current samples released by the NCBE; and a traditional UBE state uses MEE format. Matching the practice prompt to whichever of these applies to the student is what Claude is told to do in essay mode of the bar-prep-questions skill, which ships in the law-student plugin of Anthropic's claude-for-legal GitHub repository.